`ClaudeRunnersBelowFloor` is a critical-severity Prometheus alert for Claude Code self-hosted environments (public beta on Team and Enterprise plans). It fires when fewer registered, scraped runners than a minimum count, the floor, remain for 10 minutes. Runners are the processes that execute cloud sessions on your hosts. Use it for fixed fleets only: with on-demand runners the count follows demand, so it would fire whenever demand is low.

```yaml
- alert: ClaudeRunnersBelowFloor
  expr: (count(claude_code_self_hosted_runner_info{namespace="claude-runners"}) or vector(0)) < 2
  for: 10m
  labels: {severity: critical, namespace: claude-runners}
```